How does a Python program know that a streamed Claude reply has moved from thinking to its text answer? Each content block announces its beginning with an event, and that event says what kind of block follows. In the Anthropic Python SDK for the Claude API, the event's type is `"content_block_start"`, and the kind, such as `"thinking"` or `"text"`, is in `event.content_block.type`.

```python
with client.messages.stream(
    model="claude-opus-5-6",
    max_tokens=64000,
    messages=[{"role": "user", "content": "Plan a garden layout"}]
) as stream:
    for event in stream:
        if event.type == "content_block_start" and event.content_block.type == "text":
            print("\n--- answer begins ---")
```